A moving company's quote assistant writes a note file for every customer inquiry. Browsing storage one day, the developer finds notes from moves finished two summers ago, unopened since, and had assumed that something on Anthropic's side would clear them.

Those notes come from Claude's memory tool, which lets Claude keep files under `/memories` across conversations. The tool is client-side: Claude only requests operations, and the files live on the moving company's infrastructure. Expiration is therefore a safeguard that the application owns.

The recommended practice is to periodically delete memory files that haven't been accessed in a long time. The test is last access, so an old note that the assistant still reads stays, while one left untouched goes. The developer picks the cutoff and the schedule, and runs the cleanup as a recurring job against the app's own storage.